**Which fields does the external key update body take?**

*Quick one: what can I put in the JSON, and is anything required?*

Three parameters, none of them required. The request body of the Claude API's Update External Key endpoint (`POST /v1/organizations/external_keys/{external_key_id}`) accepts:

- `display_name`, a human-friendly name
- `geo`, the data residency geo
- `provider_config`, the KMS provider identity and auth coordinates

Each is optional and also nullable. Because the update is partial, a parameter you leave out stays as it is. Keep the restrictions in mind: `geo` and `provider_config` can't be changed once any workspace references the config, and a Google Cloud key's provider and `key_name` can't be changed at all.